**Four Claude models, no idea where to begin. Which is the default pick?**

Begin with Claude Opus 5.6, whose model ID is `claude-opus-5-6`. Anthropic recommends it as the starting point for most workloads when you are unsure which model fits. Claude Opus 5.6 is aimed at complex projects, in particular long-running agentic coding and knowledge work. It costs $4 per input MTok and $20 per output MTok, where MTok means one million tokens. If your evals on Claude Opus 5.6 at higher effort still fall short, Claude Fable 5.2 is the next model to try. An organization that uses zero data retention should review the data retention requirements before settling on Claude Opus 5.6.